Hyphens slow Mei down. She types on a compact keyboard, and every time she needs Claude Code's `/add-dir` command she pauses to hunt for the dash.

In Claude Code v2.1.236 or later she can skip it. The `/` command menu ignores the `:`, `_` and `-` separators when it compares her typing to command names, so this input:

```
/adddir
```

highlights `/add-dir` as the top suggestion. Pressing `Enter` then runs the highlighted command.

Only those three separator characters are ignored; the letters still have to match the command's name or alias, from the start of the name or from a word within it. If Mei mistypes a letter, Claude Code highlights nothing, and `Enter` submits the text as typed and reports "Unknown command".